`karaoke` and `reels-pop` are the two center-positioned presets of `quickdesign video subtitle`, the captioning command in the QuickDesign CLI. The `karaoke` preset shows bold white Montserrat at size 80 with a yellow highlight and 3 words per line, and is intended for music or lyric content. The `reels-pop` preset shows yellow Bebas Neue at size 110 in black weight, with a red highlight, a 4 px black stroke and 1 word per line, for punchy hooks that grab attention.

```bash
quickdesign video subtitle ./final.mp4 --style karaoke -o ./final-subbed.mp4 --wait
```